# Worked example: taking a break from Claude Max on an iPhone

Priya subscribed to Claude Max through Claude for iOS. She uses Claude Duet with a few scheduled tasks, and she has part of this cycle's monthly API credits left. These are the credits included with Max, Ultra, and Team plans. She wants to stop paying for a few months and come back later.

**Cancelling.** In Claude for iOS, Priya opens the side menu, taps her initials at the bottom (the gear works too), and taps "Billing." She selects "Manage subscription" and follows the prompts. Had she already deleted the app, Apple's App Store resource "If you want to cancel a subscription from Apple" would have shown her how to unsubscribe.

**The remaining days.** Her cancellation takes effect when the current billing period closes, so she keeps using Max until that day.

**Her API credits.** Priya can't get money back for the unused monthly API credits, because they came with the plan and were never purchased. They expire at the end of the billing cycle, as they do every cycle. Cancelling stops new monthly credits from arriving, but she can use the ones she holds until they expire.

**Claude Duet.** After Max ends she won't be able to open Claude Duet, and her scheduled tasks go on hold. Since she plans to resubscribe, she leaves her Claude Duet data in place, and Anthropic keeps it for her return. A user who didn't want that data kept would need to delete it before the plan ended.